**Choosing prompt cache settings in the Claude Go SDK: lifetime, placement, evidence**

Prompt caching on the Claude API leaves a Go developer two choices and one check. The choices are made with `CacheControl`, the field that marks a request's content for caching.

**Choice 1: how long the entry lives.** The lifetime is called the TTL (time to live).

| Need | `CacheControl` value |
|---|---|
| Default lifetime, 5 minutes | `anthropic.NewCacheControlEphemeralParam()` |
| Longer lifetime, 1 hour | `anthropic.CacheControlEphemeralParam{TTL: anthropic.CacheControlEphemeralTTLTTL1h}` |

A job that reuses one prompt every twenty minutes outlasts the default window between calls, so the 1-hour value is the one that fits it:

```go
System: []anthropic.TextBlockParam{{
    Text:         longSystemPrompt,
    CacheControl: anthropic.CacheControlEphemeralParam{TTL: anthropic.CacheControlEphemeralTTLTTL1h},
}},
```

**Choice 2: who picks the block.** Setting `CacheControl` on a block, as above, puts the marker exactly there. Setting the top-level `CacheControl` field on `anthropic.MessageNewParams` hands over the placement, and the marker lands automatically on the last cacheable block. Pick the block-level field when a particular block must carry the marker. Pick the top-level field when the last cacheable block is the right spot.

**The check.** Whichever combination is chosen, the response's usage data shows whether caching took effect:

```go
fmt.Println("created:", resp.Usage.CacheCreationInputTokens)
fmt.Println("read:", resp.Usage.CacheReadInputTokens)
```

Compare both numbers across repeated requests to verify cache hits.